**I'm a solo advisor and all my client records already live in Wealthbox. A colleague told me the Claude connector is aimed at people like me as well as the big firms. Is that right?**

Your colleague is right. The Wealthbox listing in the Claude marketplace names three audiences for the connector: financial advisors, enterprise RIA firms and broker-dealers. Financial advisors are named in their own right, separately from the two kinds of firm. One condition covers all three groups, which is that they are "already running client relationships in Wealthbox." You meet it, since your client records are in that CRM. The connector works by bringing a user's Wealthbox data into Claude, so it is meant for existing Wealthbox users.